**Why a test call can't verify what your BAA covers**

Trying a Claude API feature and seeing the call succeed is not a valid check before sending protected health information (PHI). A zero data retention (ZDR) arrangement lets features through even when a Business Associate Agreement (BAA) excludes them, since being ZDR eligible and being covered by a BAA are different things. The eligibility tables alone aren't enough either. For what the BAA covers, also read the HIPAA Implementation Guide (trust.anthropic.com/resources).